**Shortest Ruby snippet for schema-shaped output from Claude?**

*No background needed, just the call.*

Create a client, then call `messages.create` with four arguments. This uses structured outputs, which hold Claude's reply to the JSON schema you supply:

```ruby
client = Anthropic::Client.new

response = client.messages.create(
  model: Anthropic::Model::CLAUDE_OPUS_5_6,
  max_tokens: 1024,
  messages: [{ role: "user", content: "Who is the sender? Regards, Mira Patel" }],
  output_config: {
    format: {
      type: "json_schema",
      schema: {
        type: "object",
        properties: { name: { type: "string" } },
        required: ["name"],
        additionalProperties: false
      }
    }
  }
)
```

`Anthropic::Client.new` is called without arguments here, and the constant selects `claude-opus-5-6`. The nesting runs from `output_config` to `format` to `schema`, and `type: "json_schema"` sits beside `schema` inside `format`. Remove unsupported schema features before sending, because they return a 400 error.